A veterinary clinic's scheduling software is getting two Claude features. One answers questions about open appointment slots. The other cancels bookings, and the receptionist wants to click "confirm" before any cancellation happens.

The slot lookup suits the tool runner, a beta feature of Anthropic's SDKs. It takes over the agentic loop, the repeated exchange of tool calls and tool results. It runs each tool that Claude requests, handles the request/response cycle, manages conversation state, wraps errors, and provides type safety and validation. The developer defines the tools with the SDK helpers and starts the runner.

Cancellations call for the manual loop, in which the developer's own code handles tool calls, tool results, and the conversation. The manual loop is the right choice whenever human-in-the-loop approval, custom logging, or conditional execution is needed, and the receptionist's confirmation is a case of human approval.